**`server_tool_use` content block (Claude Messages API)**

`server_tool_use` is a content block type in the Claude Messages API for a call to a server tool. It has an `id` matching `^srvtoolu_[a-zA-Z0-9_]+$`, an `input` object, and a `name` limited to seven values:

- `web_search`
- `web_fetch`
- `code_execution`
- `bash_code_execution`
- `text_editor_code_execution`
- `tool_search_tool_regex`
- `tool_search_tool_bm25`

The example leaves `input` empty to show only the block's shape.

```json
{"type": "server_tool_use", "id": "srvtoolu_01", "name": "web_search", "input": {}}
```